**Q: Can I force Claude in Office to always ask users before it changes a document?**

You can lock the permission mode. Add `permission_mode.accept_all_edits` to the `disabled_features` key of the Claude for M365 add-ins, and users stay in "Ask before edits". They can't turn on "Accept all edits" or "Skip all permissions", and anyone already in either mode goes back to "Ask before edits".

There are two limits. The add-in keeps the mode saved on the device, and that mode applies again wherever the slug doesn't: for a user or file your setting doesn't cover, or after you remove the slug. The slug also leaves connector "Always allow" choices and Outlook's "Always allow mailbox search" as they are.